Redeeming a fallback credit token discounts one set of tokens only: those that the refused request read from its cache. In this Claude Platform beta (header `fallback-credit-2026-07-01`), the retry on the fallback model bills them at that model's cache read price, not at its write price. The read price differs by model, so the saving depends on where the retry goes. All remaining tokens are charged at the usual model prices, and a partial response included in the retry is billed as normal input.